**Measuring time and tokens for a Managed Agents thread on Amazon Bedrock**

Timing figures and running token totals are available per thread in Claude Managed Agents on Amazon Bedrock (beta), but only once the thread has run for the first time. Before then, the fields that hold them are null, so code reading them needs a null check. Timing values such as `active_seconds`, `duration_seconds` and `startup_seconds` appear under `stats` on the session thread object, and cumulative token counts appear under `usage`.